A tenant administrator at a public health agency has just added routing rules for a dozen epidemiologists who were stuck outside Claude for Government. He has set himself a reminder to go back and delete each name from the lists of stuck people once they get in.

He can drop the reminder. The Identity and access page keeps two lists of unplaced users. **Rejected sign-ins** shows people who tried to sign in and were turned away, and **Synced, not routed**, in the **Provisioning rules (SCIM)** section, shows directory entries not yet linked to an account. Once a person is placed in an organization, Claude for Government cleans up their entries in these lists automatically. As each epidemiologist is placed, their entries go away with no action from the administrator.